A lab technician wants to release his Claude skill publicly, warn people that it needs network access, and record who wrote it. He asks where such details go. Anthropic's guide to building skills for Claude lists three optional fields for the YAML frontmatter of SKILL.md, beyond the required name and description.

The license field is for making a skill open source, and MIT and Apache-2.0 are common choices. The compatibility field takes 1-500 characters and indicates environment requirements, such as intended product, required system packages or network access needs. The metadata field holds any custom key-value pairs, with author, version and mcp-server suggested. The guide's example looks like this:

```yaml
metadata:
  author: ProjectHub
  version: 1.0.0
  mcp-server: projecthub
```

His network note goes in compatibility and his name under metadata.